**Q: I'm porting an External Storage lookup from Python to Go. I assumed the filter is `user_profile_ids` in every Claude SDK. True?**

No, the spelling follows each language. When you list External Storage (the Claude Admin API's name for buckets registered for Enterprise Frontier Safeguards), the HTTP parameter on `GET /v1/organizations/external_storage` is `user_profile_ids[]`. In Go you want `UserProfileIDs`. The full set:

| SDK or tool | Filter name |
|---|---|
| Python, TypeScript, Ruby | `user_profile_ids` |
| C# | `UserProfileIds` |
| Go | `UserProfileIDs` |
| Java | `.addUserProfileId()` |
| PHP | `userProfileIDs` |
| Rust | `.user_profile_ids()` |
| CLI | `--user-profile-id` |

Watch the capitalization: C# ends in `Ids`, while Go and PHP end in `IDs`.